**I maintain our Admin API integration for Claude Enterprise. If a project tag is required, is its value guaranteed to stay on the project?**

No, and your integration is the exception. A required project tag is one that makes users set a value on new projects created on the web. In the web interface, a person editing the project can change that value to a different one but can't remove it. The Admin API isn't held to that rule and can still remove a required tag's value.

Take care with any key that has the `write:project_tags` scope. Spend in a project with no value for a tag is reported as "No tag value." Project tags and the Admin API for them are both in beta, so paths and names may change.